During a code review at a furniture maker, the tech lead notices that the handler for the embedded Zoom phone acts on every message it receives. Nothing in it asks where a message came from.

The missing step is an origin check. For security, the Smart Embed Event Contract in the Zoom plugin for Claude says an integration should validate this condition:

```
event.origin === https://applications.zoom.us
```

The field `event.origin` identifies the origin of the event, and the comparison is a strict equality against that one address. The lead can ask for the check at the top of the handler, so that a message claiming to be a Zoom Smart Embed event such as `zp-call-connected-event` is processed only after its origin matches `https://applications.zoom.us`. Messages that fail the comparison go no further.